**Channels and `/goal` as alternatives to scheduled tasks in Claude Code**

Channels and `/goal` cover two cases that sit next to Claude Code's scheduled tasks, which re-run a prompt on an interval. Channels let a session react to events as they happen instead of polling for them; for example, your CI can push a failure straight into the session. `/goal` keeps the session working turn after turn toward a condition, so the work is driven by that condition and not by an interval.